voiceflow-environments is a skill in the Voiceflow plugin for Claude that deals with Voiceflow environments. It resolves environment aliases and drafts, clones environments and compares changes. Merging and publishing are also within its scope, but with a condition: the skill directs Claude to "merge or publish only after the user confirms each action." This wording comes from the plugin's listing in the marketplace on claude.com.